**Troubleshooting: an admin page is missing or incomplete for a Claude Enterprise custom role member**

These entries apply to members of a Claude Enterprise organization whose role is "Custom" and whose admin permissions come from a custom role.

**Groups, Roles, or Models is missing.** All three pages require the Identity & Access permission at View or Manage. Models is the page for the default model and model access.

**Members is missing.** This page requires User Management, a Manage-only permission that covers inviting members, changing member roles, removing members, and managing pending invitations. The Members page has no view-only mode.

**Analytics is not in organization settings.** It is reached through Analytics in the user menu. The View-only Analytics permission provides usage analytics, Claude Code analytics, feature adoption metrics, and the ability to create and view surveys.

**Only part of "Organization and access" is available.** Identity & Access unlocks single sign-on (SSO/SAML, group mappings, provisioning), verified domains and domain memberships, the IP allowlist, session settings, restrict organization creation, and organization merger requests. The organization name, default capability settings, the organization-wide system prompt, and other sections still require the Owner role.

**SSO settings are visible but locked.** The role has Identity & Access at View. That level displays SSO and SAML configuration, verified domains, domain memberships, the IP allowlist, session settings, group and role definitions, and provisioning settings. Manage is needed to edit SSO, manage domains, edit the IP allowlist or session settings, create and edit groups and roles, or configure provisioning.